A two-person team is planning a real-estate listing assistant on the Claude API. Their basic request works, and their whiteboard lists things they expect to build by hand: a way to connect Claude to their listing lookup, handling for long chats with buyers, and a parser that coaxes replies into a fixed shape.

Before writing that code, they should check what Claude Platform already provides. Claude's capabilities there include tools, context management and structured outputs, and the list goes beyond those three. For this team, tools is the area to read about for the listing lookup, context management for the long chats, and structured outputs for fixed-shape replies. The Features overview, at https://platform.claude.com/docs/en/build-with-claude/overview, is the place to browse all Claude capabilities. It is suggested for developers who have grown comfortable with the basics of the Messages API, the interface used in every Claude integration.